**House rules for publishing a hill-climb round, with reasons**

Our team tunes a Claude-powered app with the claude-api skill's `/claude-api hillclimb` workflow. A *round* applies one change and runs the eval; the *runner* is the process that executes the cases and appends results. These rules govern what we show after each round.

**Rule 1: Rebuild the report every round, after the runner exits.** Run the report builder with `node` or `bun` on `.claude/hillclimb/<flow>/` and update the status table alongside it. A runner that is still appending results means the build waits.

**Rule 2: A mid-run report is never published.** Such a report scores the unfinished variant on however many cases have landed. The warning signs vary by builder. In the full viewer (`build-report.mjs`) the variant carries a badge marking it as a partial `N/M cases` run. In the lite report (`build-report-lite.mjs`) the only clue is a case count lower than expected.

**Rule 3: Inspect the new row before pointing anyone at it.** The spot-checks from Step 0.5 of the workflow apply again each round, in the status table and, when the full viewer is in use, in its Summary tab. All metric and perf columns must be filled, believable and in line with what was changed. If the change predicts that a column will move and it did not move that way, suspect the runner.

**Rule 4: Zeros in cost or latency are defects.** A `$0.00` cost or a `0.0s` latency indicates a runner bug, and so do result rows without the underlying `usage` or `latency_s` fields. These values are never quoted as savings or speedups.